Giving every developer in a group the same remote MCP servers, without taking away servers they configure on their own, is possible from a Claude apps gateway policy. The servers have to use `http` or `sse`. Check versions first: the gateway server and the Claude Code clients each need v2.1.259 or later, and an older client disregards the setting. The policy key for this is `managedMcpServers`.